# How a move from Claude Enterprise to Claude Desktop on 3P is structured

Claude Desktop on 3P is the Claude desktop app configured to send all model inference through a third-party provider: Amazon Bedrock, Google Cloud's Agent Platform, Microsoft Foundry, or an organization's own LLM gateway. For admins leaving Claude Enterprise for it, Anthropic recommends a gradual move. Users switch in waves, one set at a time, while both products run side by side for an overlap period. The organization fixes a clear cutoff date, hands every user a short checklist to finish before moving, and leaves claude.ai available until the final wave has imported its history.

The work falls into five phases:

1. Plan for migration.
2. Set up the new environment.
3. Prepare existing users.
4. Run a pilot, then move in waves.
5. Wind down Claude Enterprise.

Planning begins with an inventory: users, shared projects, skills the organization provides, connectors in use, access programs, restricted models, and custom roles. Claude Code CLI users are counted as well, with a note of the server-managed settings, cloud sessions, and claude.ai connectors they depend on. Five areas each receive one named owner: the cloud account, device management, identity, network, and communications and training.

One group needs an early decision. Claude Desktop on 3P includes neither the Claude mobile apps nor claude.ai in a browser. People who rely on them, such as executives working from a phone or tablet, should be listed so the organization can decide whether they keep Claude Enterprise seats.

Record keeping belongs to the third phase. The Primary Owner, the only role that can do so, runs an organization export. The file should be downloaded at once, since its link expires after 24 hours and may work only one time.